**Route B in Binder Gauntlet: the same design loop, run through a scheduler**

Binder Gauntlet is a plugin in Anthropic's anthropics/life-sciences GitHub repository for designing and checking de novo miniprotein binders. Its cluster README (`binder-gauntlet/cluster/README.md`) distinguishes two ways of running the GPU work. Route A runs the design loop on a single data-centre GPU. Route B sends the GPU work to a cluster managed by Kubernetes or Slurm.

The two routes differ in one respect only. Claude Code holds the loop in both, but under Route B every GPU step listed in `steps.md` is turned into one batch job. The Claude Code session writes that job, submits it with `kubectl` or `sbatch`, waits for it to end and reads the result back.

No wrapper script comes with Route B, and the omission is deliberate. The README's argument is that a platform team already has its own conventions for GPU jobs, and that a session calling `kubectl` and `sbatch` directly, under the rules set out on that page, adapts to those conventions faster than a tool from the authors would.

The README is plain about maturity. It gives Route B's status as "written down, not yet run on a customer's cluster." The design loop itself has been run many times on single data-centre GPUs, but pushing each step through a cluster scheduler from a Claude Code session is untested. Users are told to expect adjustments to node selection, storage and the container image for their site.

The README also recommends an order of work: do Route A once first. `TOOLS.md` is the file in which the user tells Claude how to call each design tool, and a Route A run proves it before the cluster adds unknowns of its own.